An accounting firm with a long client list can reach all of its connected Ramp businesses in Claude through just one Numbers Game login, with each company matched to one Ramp entity. This setup for firms with many clients is how the NumbersGame Ramp plugin works, according to its listing on the Claude marketplace, where it is offered for reading Ramp spend beside QuickBooks Online or Xero books.